# How to save your own API key for a Claude Science plugin's site

Some plugins in Claude Science, the set of science plugins in Claude, look things up on public websites. You can save your own API key for a site that one of your plugins uses.

## Before you start on a Team or Enterprise plan

An Owner has to act first. In **Organization settings > Capabilities**, the Owner turns on the **API keys for plugins** toggle. If the site is still waiting to be allowed, as happens when a plugin update adds a new site, the Owner allows it on that page too.

## Option 1: add the key when Claude needs it

Work as usual. When Claude needs a key that you haven't saved, a card appears under its reply, and you can add the key from that card.

## Option 2: add the key in advance

1. Open **Settings > Capabilities**.
2. Find **Credentials** and select **Manage** beside it.
3. Select **Add key** beside the site.
4. Paste your key.
5. Select **Save key**.

## What happens to the key

Anthropic keeps the key in secure storage. The key is attached only to requests that your plugins are allowed to make to the site you saved it for. Claude uses it for code that runs in the cloud, in chats of your own that aren't shared, so code on your own compute or in the new version of projects (beta) doesn't receive it.